A backend developer extending Anthropic's Computer Use Demo faces three design choices: how to hold a group of related values, how to declare a common shape that several classes must share, and how to report that something went wrong. She would like to match the project's conventions.

The coding standards in the demo's CONTRIBUTING.md, in anthropics/claude-quickstarts, answer each one. Structured data goes in dataclasses, and `tools/base.py` has examples she can read. Interfaces are defined with abstract base classes (ABC). Errors are handled using the `ToolError` and `ToolFailure` classes.

So her group of related values becomes a dataclass, her shared shape becomes an abstract base class, and her failure paths use `ToolError` and `ToolFailure`. Following these conventions affects acceptance, because adherence to coding standards is one of the criteria the maintainers use when assessing new features.